**Decision guide: which plugin skills and connectors do variance slides in Claude Cowork need?**

Claude Cowork can build executive slides from variance data with several optional helpers. Your situation determines which ones to add.

**Is the Finance plugin available to you?** If so, add it. It includes `/financial-statements` plus seven more close-week skills, and it arrives knowing how to read a variance table and present it to executives. If your admin manages plugins and Finance isn't available yet, go ahead without it, since the prompt that builds the slides does not depend on it.

**Do you need statements or explanations?** Choose `/financial-statements` for an income statement, balance sheet and cash flow statement with period-over-period comparison and variance analysis. Choose `/variance-analysis` to break variances into their drivers, with narrative explanations and waterfall analysis.

**Where does your material live?** Connectors give Cowork direct access to your systems under permissions that you control. All of them are set up under Customize → Connectors.

| Your need | Connector |
|---|---|
| Read the variance workbook and produce a real .pptx with editable charts on your master layout | Microsoft 365 |
| Fetch the brand template and last quarter's deck from the shared FP&A (financial planning and analysis) folder | Google Drive |
| Get actuals when nobody has built a variance workbook yet | NetSuite (optional) |

NetSuite pulls actuals straight from the general ledger. A team that already has its workbook can leave that connector out.